**Models with a 1M-token window and fallback credit retries**

An application that calls a Claude model with a 1M-token context window and plans to redeem fallback credit tokens (beta) after refusals has one beta it can drop. A token redeems only if the original request and the retry agree on their non-exempt betas, and this one has no effect on such models. Omit it from the request that might be refused, and omit it from the retry as well. The beta in question is `context-1m-2025-08-07`.